Developers who want to run agent sessions with Claude have two supported platforms to choose from, the Claude API and Claude Platform on AWS, and the feature is offered as a beta on each of them. That feature is Claude Managed Agents. Its beta is identified by a header value made of the feature name and a date: `managed-agents-2026-04-01`.